# Worked example: following one MCP server URL through Claude's OAuth flow

A developer adds an authenticated MCP server as a custom connector in Claude on claude.ai and types this address:

```
HTTPS://Your-Server.example.com:443/mcp/
```

**The `resource` value.** On both the authorization request and the token request, Claude sends the RFC 8707 `resource` parameter, which names the server that the token is meant for. Its value is the canonical form of the URL. The scheme and host are lowercased, the default port and trailing slash are removed, no fragment is present, and the path stays:

```
https://your-server.example.com/mcp
```

**The audience check.** The authorization server should issue tokens with that canonical string as their audience. The MCP authorization spec obliges the MCP server to confirm that every access token was issued for it, so the server examines `aud`. A strict byte-for-byte comparison against the typed address would reject the token, because the two strings differ. Accepting the canonical value avoids that. The server may instead rely on another audience-binding mechanism that its token format supports, provided it proves the token was minted for this server rather than another service.

**The metadata location.** Because the endpoint has the path `/mcp`, that path is appended to the well-known address of the protected resource metadata:

```bash
curl -i https://your-server.example.com/.well-known/oauth-protected-resource/mcp
```

**A variation with a redirect.** Suppose the registered address forwards to `www.your-server.example.com`, a different hostname. Claude follows the redirect but drops the `Authorization` header on the way. The target receives no credential and answers `401`, and the developer sees "Authorization with the MCP server failed." The fix is to register the URL that the server actually listens on.